Possible misuse spotted by automated review reaches a platform as a file in its own bucket, under `gs://YOUR_BUCKET/review-cases/`. The platform investigates, then stores a response file in the same bucket at `gs://YOUR_BUCKET/review-responses/CASE_ID.json`, named after the finding's `id`. Without a response inside 7 calendar days, Anthropic may take action. In Enterprise Frontier Safeguards (EFS), in beta on Claude Models on Google Cloud (Google managed), such a finding is called a Safety Case.